**When a wheel is too large to upload**

A release of the Claude Agent SDK for Python can go ahead with a wheel missing. If one wheel is too big for PyPI, the publish job skips it, puts a warning on the run, and uploads the remaining wheels along with the sdist, the source distribution. The skipped file can still be found among the build artifacts of the run. Two cases do fail the release: an oversized sdist, or all wheels being oversized. The threshold is 250 MiB, the per-file limit that pypi/support#12263 raised from the 100 MiB default for the `claude-agent-sdk` project.